A new workspace administrator at a nonprofit wants a quick terminal check of what each role grants for one Claude connector, without writing a program. A single curl command to List Connector RBAC Roles, in the beta Connectors API, does it. He sets `CONNECTOR_ID` to the Connector's `mcpsrv_` ID and `ANTHROPIC_API_KEY` to an accepted credential, such as an Admin API key with the `read:connectors` scope.

```bash
curl https://api.anthropic.com/v1/organizations/connectors/$CONNECTOR_ID/rbac_roles \
    -H 'anthropic-version: 2026-10-21' \
    -H 'anthropic-beta: ce-connectors-2026-09-16' \
    -H "Authorization: Bearer $ANTHROPIC_API_KEY"
```

The key travels as a bearer token, and dropping the `anthropic-beta` line turns the response into a `404`. The command works for Claude Enterprise organizations only; Claude Platform (Claude Console) organizations and organizations with HIPAA readiness enabled are excluded.